`auto_open.default_on` is an admin feature control for Claude for M365 that lets an administrator turn off the default of the **In files where you've opened Claude** setting, which is otherwise on until the user changes it. The setting also starts off when the add-in cannot confirm the administrator's settings for the connection in use, for example a connection the user chose to keep when the deployment named another. In either case the user can still turn it on. Once a user has made a choice, it stays in force even if an administrator changes the default later.